When a plant system offers no connector of any kind, scheduled file exports can still feed its data to Claude for Manufacturing, the manufacturing plugin on claude.com. Exports are one of three routes that the plugin's listing describes. The second is the custom-connector skill, which handles systems outside the named set. The named set is Autodesk Fusion, Infor M3, Oracle NetSuite and Microsoft 365, each of which works with the plugin once it is connected.